**In-memory secret store and MCP Inspector CLI catalog writes**

An in-memory secret store restricts what the MCP Inspector CLI writes to its catalog of named servers. The secret store is where the Inspector puts `env` values and client secrets. When it lives only in memory, a write that supplies `-e` values is refused, and so is a `--rename`, because the secrets would be lost when the run exits. Both commands below are refused in that setup:

```bash
mcp-inspector --cli node build/index.js -e API_KEY=secret --method servers/add --server my-server
mcp-inspector --cli --method servers/edit --server my-server --rename my-renamed-server
```